**Decision guide: which company's account of Claude commerce agents fits your situation?**

Anthropic's commerce blueprint offers reference shopping and merchant agents built on Claude. The companies quoted at its launch start from different positions, so their statements speak to different readers. Each point below is the named company's own claim.

**If your team is building its first agent on Claude,** Zomato's report is the closest match. Its engineers ran the blueprint with no blockers, and the setup behaved exactly as documented. Zomato recognized the practices baked in, "from tool iteration limits to prompt caching", from building its own agent, and expects first-time teams to skip weeks of trial and error.

**If you need an agent connected to a merchant's store,** one commerce company says it is building a reference storefront implementation on Anthropic's blueprints, connecting them through Catalog, UCP and Shop Sign-in. It says merchants can then use Claude for agents that help customers find products, check out and ask about orders.

**If you hold more customer data than staff can act on,** Klaviyo describes that condition for every brand on its platform. It says Claude converts consumer preferences and performance data into insights, campaigns and personalization that drive revenue.

**If your advantage is proprietary data and human expertise,** Intuit's approach is relevant. It is combining those assets with frontier AI reasoning, Claude included, to create what it calls a "financial system of intelligence" that shows customers what is changing in their business and why.

**If you want outside help reaching production,** Accenture regards the blueprint as a proven starting point that can speed deployment, and says its retail and consumer goods expertise can help clients move from concept to production faster.